Switching Claude off in one Slack channel takes a single field, and the channel's remaining settings need not be resent because they keep their values. That field is `enabled` (`Enabled` for C# and Go developers). A Claude Enterprise organization sends it, along with the channel ID that starts with `slch_`, to the beta Claude Tag API. The Python method is `slack_channels.update`:

```python
client = anthropic.Anthropic()

client.beta.organization.claude_tag.slack_channels.update(
    "slch_011CZkZmRt4vNq8sHbYw2KdX",
    settings={"enabled": False},
)
```